Setting up Claude Code, seeing it in action and enhancing it with Model Context Protocol (MCP) servers are topics that a Claude API course on Claude Academy also covers. A lesson on Anthropic apps comes first, and those three follow it. In the course "Building with the Claude API", the section that holds them is titled "Anthropic apps - Claude Code and computer use".